BrowseComp, in an easy slice run on earlier Claude models, supplies Anthropic's evidence that an orchestrator (a frontier model delegating to lower-cost workers) pays on routine work with a long cost tail. The measurement is narrow, because it covers only problems that the delegated configuration answered correctly in every run. A team with this kind of work should measure the case first, looking at accuracy as well as cost.